**Why a group member may be missing a connector**

A person can belong to a directory group in Claude for Government and still not receive an MCP (Model Context Protocol) server that was added for that group. The cause is that each person is governed by a single group's settings, connectors included. If the person is in more than one group and a different group's settings apply, the server is not delivered through the first group. Adding a connector for a group is therefore no guarantee that all of the group's members get it.